`ccr_agent_proxy_profile_deleted` is the Compliance API activity for the deletion of a Claude Code agent proxy profile, a named and reusable bundle of access policy. The deletion removes the profile's policy from everything it was bound to and also deletes the credentials attached to it. Credentials hold the secrets that the agent proxy injects into requests to approved external services. Each deleted credential additionally emits its own `ccr_agent_proxy_credential_deleted` activity, with at most 100 of those emitted per profile deletion.